**Q: What's the right way to have Opus in one terminal and Sonnet in another with Claude Code?**

Launch each terminal with its own `--model` flag:

```bash
# terminal 1
claude --model opus

# terminal 2
claude --model sonnet
```

The `--model` flag applies only to the session you launch with it, and the `ANTHROPIC_MODEL` environment variable is scoped the same way. That makes the flag the better fit for running different models at the same time. Avoid doing this by switching with `/model`: typing `/model <name>` or pressing `Enter` in the picker also saves the choice in your user settings as the default for new sessions.